Anthropic's data team ties the appropriate number of offline evals for an analytics agent to two things: the complexity of the business area and the complexity of the underlying data model. Its June 3, 2026 article advises calibrating the count by tracking how well offline accuracy predicts online accuracy. In the team's experience, returns diminish past a few dozen evals per topic (for example, "growth"), and that ceiling drops with each new model generation.